A technical expert retained in a patent case is told that the lawyers may argue the product is equivalent to the claimed design, and he asks what that analysis will contain. In the `/claim-chart` skill of Anthropic's litigation-legal plugin, a doctrine of equivalents (DOE) candidacy row has a one-paragraph function-way-result sketch, per-element flags for prosecution history estoppel and dedication-to-the-public risk, and citations to evidence supporting the equivalent. Its columns are:

```markdown
| [#-DOE] | Element | Accused feature | Function-way-result | PH estoppel? | Dedication risk? | State |
```

Sometimes the rows can't be produced, because no accused-product evidence grounds function-way-result or no prosecution history is available. The skill then tells Claude to say so explicitly and route to `needs-evidence` instead of skipping DOE silently. In the sample row, the estoppel cell reads `[needs-evidence: prosecution history]`.